A museum's audio-guide app answers visitor questions with direct Messages API calls and drafts new tour scripts in Managed Agents sessions. Its developer has begun a home-made logging wrapper for the agent half, assuming built-in tracing stops at direct calls.

The wrapper is unnecessary. OpenTelemetry API tracing on Claude Platform has the status Available for both the Messages API and Managed Agents, on all models. The API can emit a span, a record of one operation, for each model request and each tool use that it runs, with no code change. To receive the spans, an organization admin adds a destination, which holds the observability platform's OTLP endpoint and its credentials. The feature is offered on the Claude API, Claude Platform on AWS, and Claude Models on Google Cloud (Anthropic managed), where `roles/claude.admin` allows adding and changing destinations.